Tired of pasting the same cleanup steps into every notebook, a staff scientist with a dozen datasets wants one function that does them all. The scvi-tools skill in Anthropic's Bio-Research plugin provides `prepare_adata()` in `scripts/model_utils.py` as a complete preparation function. It handles mitochondrial QC filtering, cell and gene filtering, storing counts in a layer, selecting highly variable genes (HVGs) and subsetting to them. HVG selection is batch-aware if `batch_key` is provided. Registering the data is a separate step, so `setup_anndata` for the chosen model is still called afterwards, as shown here for SCVI.

```python
from model_utils import prepare_adata

adata = prepare_adata(
    adata,
    batch_key="batch",
    n_top_genes=2000,
    min_genes=200,
    max_mito_pct=20
)

import scvi
scvi.model.SCVI.setup_anndata(adata, layer="counts", batch_key="batch")
```